The `/oss-review` skill in Anthropic's claude-for-legal ip-legal plugin classifies a dependency with an unknown license as "needs review," never as permissive by default. Its stated reasoning is that "An unclassified dependency should stop a ship decision, not slip through." The license-unknown finding is one of the failure modes the skill lists among the top-of-memo flags in its review memo, and the skill sends it to an attorney before the dependency ships.